By default, Enterprise Frontier Safeguards (EFS), an Anthropic program in beta, is restricted to an organization's own internal use of Claude. There is a single exception: Anthropic can approve a company to offer EFS to its customers. Without that approval, the internal-use limit stays in place. A company should check this limit before it applies in the Verification Portal, Anthropic's site for applying to programs.